Do plain object literals still work for per-tool overrides in Claude Managed Agents? In TypeScript, Python and Ruby they do, provided they hold only `name`, `enabled` and `permission_policy`. The TypeScript entry below needs no edit. Underneath, typed SDKs treat every item in the `configs` array of `agent_toolset_20260401` as one of eight per-tool union members told apart by `type`, with names such as `BetaManagedAgentsWebSearchToolConfigParams` and `BetaManagedAgentsBashToolConfigParams`.

```typescript
{ name: "web_search", enabled: false }
```